A university IT manager wants a small group of power users to build and pass around Claude skills, which are instructions for specific tasks. She grants that ability to their role but leaves User-created skills Off for the organization, and the group still cannot build anything.

Role-based access control (RBAC) in a Claude organization governs access to capabilities such as Cowork and Code, and it also covers who can create and share skills. It operates only within the org-level skill and plugin policy settings, found in Organization settings > Plugins & skills (Policy tab). A role cannot go beyond what those settings allow.

She therefore works in two layers. First she turns User-created skills and Skill sharing On at the organization level, and then she uses RBAC to decide who gets to create and share.